An allowed call in a Claude Managed Agents session may have run because its policy allows every call, or because the server assessed that particular call and found it safe. The outcome field, `evaluated_permission`, reads `"allow"` in both cases and cannot separate them. For the policy behind the outcome, look at the object that most tool-use events carry next to it, while allowing for events that omit it. That object is `evaluation`, and its `type` names the policy, for example `always_allow`, `always_ask` or `auto`.